An IT administrator, Bongani, is testing how Claude handles apps on a Mac before briefing his developers. Some approval requests carry an extra line of caution and others don't, and he wants to explain the pattern.

In the Claude Code CLI, computer use asks for approval the first time Claude needs an app in a session. Apps with broad reach get an added warning that states what approval grants:

- "Can run commands on your computer" appears for Terminal, iTerm, VS Code, Warp, and other terminals and IDEs.
- "Can open, change, or delete any file, and run apps and scripts" appears for Finder.
- "Can change system settings" appears for System Settings.

Bongani can tell his team to read that line before choosing **Allow for this session** or **Deny**. On Team and Enterprise plans the feature is in public beta, and an Owner must turn it on.